**I'm new to Claude Managed Agents. My Rust program created a session, and now it just sits there. What call carries my prompt?**

Your prompt travels as an event. Build a user turn with `BetaManagedAgentsEventParams::user_message`, place it in `EventSendParams` with the session ID, and await `send` on the session events resource:

```rust
use anthropic::types::beta::sessions::events::{BetaManagedAgentsEventParams, EventSendParams};

let events = client.beta().sessions().events();
let turn = BetaManagedAgentsEventParams::user_message("List the files in the project");
events
    .send(EventSendParams::builder().session_id(&session.id).events([turn]).build())
    .await?;
```

Tool confirmations and custom tool results go through the same `send` call. Managed Agents is in beta, and the `client.beta()` methods add the beta header themselves. Open `events.stream(&session.id)` before you send, since the stream delivers only later events.